**Q: When the migration kit compared a rule-following translation with a native one, how often did the rulebook win?**

A: In 9 of 14 cases. Step 2 of the Claude Code Migration Kit's Run 1 (toml 0.10.2, Python to TypeScript, 2026-06-10) held a bakeoff between two translator agents, one following the migration rulebook and one quarantined native translator. The comparison turned up 14 material differences. The rulebook was right in 9, the native translation was right in 2, both were defensible in 2, and both were wrong in 1. The bakeoff also flagged 9 rulebook silences, meaning points on which the rulebook said nothing. According to the run notes, 10 amendments were applied at the gate.